# Troubleshooting Claude Extended Thinking on Amazon Bedrock

Extended thinking lets Claude reason before it answers. A response with visible thinking has two parts: reasoning content, which holds the thinking process, and text, which holds the final answer. These entries cover cases where the result looks different. Code is in Python.

## No reasoning text from Claude Opus 5 or Claude Sonnet 5

**Cause:** These models omit the reasoning text unless the request asks for it.

**Fix:** Add `display` with the value `summarized`:

```python
additional_model_fields["thinking"] = {
    "type": "adaptive",
    "display": "summarized"
}
```

## The request fails with a 400 error

**Cause to check:** The request uses `thinking.type: "enabled"` with `budget_tokens`. Claude Opus 4.7 and later models, Claude Opus 5 and Claude Sonnet 5 among them, reject that manual configuration.

**Fix:** Use `thinking.type: "adaptive"`, which lets Claude choose the amount of reasoning, together with the effort parameter. Make the same change for Claude Opus 4.6 and Claude Sonnet 4.6, where the manual form is deprecated.

## An encrypted byte string appears where thinking should be

**Cause:** Safety systems flagged Claude's thinking, so `reasoningContent` carries a `redactedContent` field in place of readable text.

**Fix:** Nothing needs repair. A developer cannot read the value, but it remains functional. Pass it back to Claude in later conversations and the context is preserved.